The two-terminal layout in the self-hosted Claude Managed Agents quickstart keeps Docker Compose away from the variables that the `ant` CLI needs. Both terminals work in the same `compose` directory. The first runs every `docker compose` command, and the second is reserved for `ant`, with `ANTHROPIC_BASE_URL` and `ANTHROPIC_API_KEY` set for your own server. If `docker compose up` runs in the second terminal, Compose hands those two variables to the server, and the server calls itself in place of the Claude API.